**Putting the Claude Managed Agents sandbox install into our deploy pipeline. Chart reference, version, follow-up step?**

This command installs the `cma-sandboxes` Helm chart for self-hosted Managed Agents (beta), with your settings saved in `cma-values.yaml`:

```bash
helm install cma \
  oci://us-docker.pkg.dev/anthropic-public-registry/sandboxes/charts/cma-sandboxes \
  --version 0.1.2 \
  --namespace cma \
  -f cma-values.yaml \
  --wait
```

Follow it with the preflight check that the chart's install guide describes. You'll find the guide on GitHub in the `anthropics/anthropic-cli` repository, under `sandboxes/kubernetes`. It also has the setup steps and settings for each kind of cluster, along with upgrades, key rotation, and removal.